**When the authorization server accepts neither dynamic registration nor Claude's client**

Some OAuth authorization servers lack dynamic client registration and also lack support for Claude's OAuth client, which relies on a Client ID Metadata Document. For an MCP server that Claude Enterprise reaches over an MCP tunnel, such a server leaves one path: create a client on it by hand. Give that client `https://claude.ai/api/mcp/auth_callback` as its callback URL and write down the client ID that identifies it. This manually registered client is what Claude Enterprise calls your own OAuth client.